A systems administrator has been asked to sketch the order of steps for bringing an AI assistant to staff at dozens of sites, and she would like a real sequence to compare against.

YMCA South Australia's Claude case study describes a deliberately phased implementation in three stages. First came personal adoption, whose purpose was to prove value. Second was the organizational rollout, with SSO (single sign-on) enforcement and domain capture. Third was ongoing infrastructure work, which included custom skills, MCP (Model Context Protocol) integrations and an AI Acceptable Use Policy. The custom skills encode organizational knowledge, brand standards and operational procedures, and the organization built more than 20 of them. IT Manager Regan Marshall said the technical implementation was straightforward and that change management took the bigger investment.